Subscribers to an astronomy newsletter sometimes receive a draft that ends mid-research. The TypeScript job that writes it reports success every time, and its dependencies have been pinned for a long while.

The job uses the tool runner, the beta Claude SDK loop that runs tools automatically, together with web search. When the server-side loop for such tools reaches its iteration limit, the Claude API answers with `stop_reason: "pause_turn"`. On `@anthropic-ai/sdk` releases before 0.121.0, and on Python `anthropic` releases before 1.1.0, the runner ends there and returns the paused turn as the final message, raising no error.

On those releases, handle `pause_turn` in a manual loop: append the paused response unchanged as a new assistant message, send the request again, and cap the resumes. From 0.121.0 and 1.1.0 onward, the runners resume paused turns themselves, counting each resume toward `max_iterations`.